The official Zoom API v2 specification is a Swagger 2.0 JSON file named `openapi.v2.json`, hosted in the github.com/zoom/api repository. According to the OpenAPI reference of the partner-built Zoom plugin for Claude (anthropics/knowledge-work-plugins), the file is deprecated and was last updated in November 2018. Its coverage is about 103 endpoints, which is only a subset of the full Zoom API, even though v2 is the current version of the API itself.